# Troubleshooting Brand Assets Made with Claude

These entries cover problems that can come up when Claude generates business cards, flyers and similar marketing materials.

**The design does not look like the brand.** Check whether the brand or style guidelines were uploaded. They are the required context for this task: along with saying which materials you need, you give Claude a document such as a style guide PDF so that it can match your exact typography, colors, spacing and overall aesthetic.

**Elements collide, or text runs too close to the edge.** Prevent this by putting audit instructions in the initial prompt:

> Make sure no elements overlap, nothing extends past the bleed area, all text stays within safe margins, and the QR code has clear space around it.

The bleed area is the strip of artwork beyond the trim line. Instructions like these prompt Claude to review its work thoroughly on the first attempt, so fewer revisions are needed.

**The prompt keeps growing and still misses the feel.** Subtle visual qualities are hard to articulate in text. Upload brand styling documents and screenshots of designs you want to match, then write "match this visual approach." Claude interprets the typography style, color relationships, spacing rhythm and overall mood from those files.

**Every new request needs the same explanation.** Once the materials are refined to your satisfaction, turn the workflow into a Skill, a reusable form of your branding approach. Talk with Claude about creating a skill that captures that approach, then upload your style guidelines and reference documents to it. Later design requests apply the expertise automatically.